`GET /metrics` is the Prometheus endpoint of a Claude Code self-hosted runner, the process that executes Claude Code cloud sessions on your own hosts. It shares a port with the runner's `/healthz` health endpoint, and the series names start with `claude_code_self_hosted_runner_`. The optional autoscaling orchestrator, which starts runners as sessions queue, has a `GET /metrics` endpoint too, carrying its own series on the port where it serves its own `/healthz`. Self-hosted environments are in public beta on Team and Enterprise plans.